**Q: Is a one-line summary like "reviews code" enough for the `description` of a Claude Code plugin agent?**

It isn't. The `description` frontmatter field defines when Claude should trigger the agent, and the agent-development skill in Anthropic's plugin-dev toolkit says it must include three things. The first is the triggering conditions, introduced by "Use this agent when...". The second is a short prose summary of the typical trigger scenarios. The third is a pointer to a "When to invoke" section in the agent body, where the detailed worked scenarios go. The skill gives this format:

```
Use this agent when [conditions]. Typical triggers include [scenario 1 in prose], [scenario 2 in prose], and [scenario 3 in prose]. See "When to invoke" in the agent body for worked scenarios.
```